**Our agent only sometimes needs its memory store. Can I wait to see how the conversation goes and hook it up on demand?**

No. Claude Managed Agents (beta) lets a `memory_store` resource be attached at one moment only: when the session is created with `POST /v1/sessions`. The AddResource operation (`POST /v1/sessions/{session_id}/resources`), which attaches resources to an existing session, handles the `file` and `github_repository` types and cannot add a memory store afterward. So the decision has to be made before the session exists: if the conversation might need the store, include it at creation.

The type has a second special property. On a self-hosted environment, `memory_store` is the only resource type accepted, still at create time only, while `file` and `github_repository` resources are rejected there.